**Why the divisor is 819 and not 840**

An image processed at 1456x819 by the Claude API, such as a 1920x1080 screenshot on a model outside Claude 4.7 and later, is extended to 1456x840 so that both sides are multiples of 28. The extra rows sit at the bottom, and extra columns would sit at the right, so the top-left origin stays in place. Converting a y coordinate back to the original divides by 819, never by 840. This extension is called padding. Claude does it for every image, and application code should not add its own.